**Q:** I'm adding a trait to anthropic-sdk-rust that users will implement themselves. What should its method signatures look like?

**A:** The CLAUDE.md of Anthropic's Rust SDK sets two requirements for a trait that callers implement. Its methods return `impl Future + Send`, so that callers can write `async fn` in their implementations. Its inputs come in one request or context value, which can gain fields later. If the trait is meant to be implemented only by the `anthropic` crate itself, a different rule applies: it is sealed, meaning that code outside the crate cannot implement it.